The public-IP requirement for Claude Managed Agents webhook endpoints applies at connect time: when Anthropic connects to deliver an event, the endpoint's URL has to resolve to a public IP address. If it resolves to a non-public IP, the endpoint is disabled at once and its `disabled_reason` is set to `auto-disabled: endpoint URL resolved to an invalid address`. Correct the resolution, then re-enable the endpoint from the Console. Events emitted while it was off are not replayed.